**Decision guide: does the Photo Restoration plugin fit the job?**

Photo Restoration is a plugin in the Claude marketplace for restoring old or damaged photos. Four questions help match a task against what its listing describes.

**Where is the photo kept?** The plugin restores photos from a person's MegaScenes library. Of the two components it includes, the one called Megascenes Photo Restoration connects to megascenes.com.

**What is wrong with it?** The listing says that the plugin repairs scratches, tears, creases, stains and faded colors. An old family portrait with a crease across one corner and washed-out color shows two of those five problems.

**What should the result look like?** Restoration, as the listing describes it, leaves "the same photo with the same people." Someone who wants that portrait repaired, with the same relatives still in it, is asking for the outcome the listing claims.

**How is the request worded?** The second included component, named photo-restoration, is described as the one to use whenever the person asks for a restored photo. Its description also covers wordings like "restore old photos", "repair damaged photo" and "photo restoration". A request to repair the damaged portrait is close to the second of those examples.

When the answers line up, the expected output is a file: the description of photo-restoration says that it delivers the restored photo as a finished file with Photo Restoration by MegaScenes. The plugin's marketplace page carries an "Add to Claude" link.